**Silent fallback in automatic prompt caching**

Automatic prompt caching, which a Claude API request turns on with a top-level `cache_control` field, aims its breakpoint at the last cacheable block. If the final block is not an eligible target, the system walks backward to the nearest block that is eligible. When no block qualifies, caching is skipped for that request. Neither outcome raises an error, so a successful response does not prove that anything was cached. The `usage` fields `cache_creation_input_tokens` (tokens written) and `cache_read_input_tokens` (tokens read) show what happened.